**`any()` as the turn loop for async tools (Python)**

`any()` drives a turn in the Python reference client for Claude Managed Agents sessions created with async tools. It calls `handle(event)`, the client's event handler, on each item of `itertools.chain(history, stream)`: the listed past events first, the live stream after them. The handler returns True when the turn is over, and `any()` stops at that first True, so later events aren't processed. For an event whose ID is in `seen`, the set of handled IDs, the handler returns False and does nothing.

```python
if any(handle(event) for event in itertools.chain(history, stream)):
    return
```